**Q: What changed in how Code Review writes its suggested fixes and comments in the Claude Code 2.1.273 release?**

Two wording improvements shipped for Code Review in that release. The first concerns suggested fixes: when other code depends on the behavior being changed, the suggestion now says what the fix must keep working.

The second concerns review comments that point to a second affected location. Those comments were improved to state that location's issue in a full sentence, where previously it could appear as a cut-off stub. Both entries are listed under Code Review in the changelog for Claude Code 2.1.273.